**Questions and answers: how Claude Academy's AI-native SDLC playbook is organized**

**What does SDLC mean?**
It stands for software development lifecycle, the process by which software goes from idea to production. Planning, design, building, testing, deploying and maintaining are the six stages that most organizations run in some form.

**What is the main content of the playbook?**
The plays are its core. They are sorted into six stages that carry the names Plan, Design, Build, Test, Deploy and Maintain.

**Are the stages a fixed sequence?**
No, the playbook calls the six stages non-linear.

**Is any part of the lifecycle left out?**
No, the six stages between them span the complete lifecycle.

**What will I find when I open a play?**
Five things appear in every play: what changes, getting started, concrete steps for implementation, governance considerations, and how you measure whether it worked.

**How do I tell whether a play depends on another?**
Read the play's "Prerequisites," where its dependencies are named. A dependency graph shows the same relationships. Plays in its top row have no prerequisites, solid arrows lead to the plays that build on a play, and a dotted arrow marks a play that helps without being required.

**If Claude supports the whole lifecycle, who answers for the decisions?**
People do. In the AI-native SDLC supported by Claude, accountability for any decision that requires judgment remains with humans.